Dropping a value from the prompt, or pushing it to the very end, is the right handling for anything that differs on each Claude API request. A support tool that generates a fresh identifier for every call and prints it above its instructions would invalidate the prompt cache for those instructions each time. Placed last, the identifier has nothing after it to invalidate. The inputs that need this handling are the per-request class: timestamps, UUIDs and random IDs.